An English teacher has accepted a post in Da Nang and needs somewhere to live before term begins. She would take a flat or just a room, and she wants to put a question to the owner once she sees a place she likes.

The find-a-rental skill, part of the Eno.vn plugin for Claude Code, is intended for someone who wants a place to rent. It finds a flat, house or room to rent in Vietnam on eno.vn, a marketplace in that country. Its coverage names Ho Chi Minh City, Hanoi and Da Nang and extends to the rest of Vietnam, so her city is included. The skill also asks the landlord about a listing, which handles her second step. She signs in with an eno.vn account and asks in Claude Code for rentals in Da Nang.